The first entry of `audiences`, a list within the issuer entry for single sign-on on a self-hosted Claude Managed Agents server, is the one that the server's browser console uses. Every token is checked against it. Because the console signs people in through the identity provider application registered for the terminal login, that application's audience belongs in the first position, ahead of any others in the list.